**Does anyone else edit our replies?**

A developer at a travel-itinerary builder considers keeping a side copy of every reply his team writes to safety reviews, in case Anthropic's access to the bucket can alter the originals. Enterprise Frontier Safeguards (EFS, in beta) already limits that access.

In a customer's bucket, on either Amazon S3 or Google Cloud Storage, Anthropic can read Safety Cases and the team's Safety Case Responses. Its identities can't write or change Safety Case Responses, and they can't read Transcripts, the readable copies of prompts and responses.

One detail is specific to Amazon S3: Anthropic's reading of Safety Cases and Safety Case Responses goes through the review role, one of the roles the customer creates in its own cloud account. The replies are visible to Anthropic but not editable by its identities, so a side copy isn't needed for that reason.